`client.organization.plugins.shares.list` in the Python SDK lists the shares of a member-owned plugin through the Claude Enterprise Plugins API. A share records who the owner has shared the plugin with. The method takes the plugin ID as a positional argument, and iterating over the result automatically fetches more pages as needed. It requires an Enterprise Admin API key with the `read:plugins` scope.

```python
client = anthropic.Anthropic()

shares = client.organization.plugins.shares.list("plugin_01Mr2wP7sU3aJ8vX5cY6nS9t")

for share in shares:
    print(f"plugin_id: {share.plugin_id}")
```